**Q: We're planning capacity for an agent that writes very long reports. How many resumes should I expect per turn, one or two?**

Don't plan around a small number. In Resumable Messages (beta on the Claude API, header `resumption-2026-10-08`), one assistant turn can pause many times, at `max_tokens`, at the server timeout or with `pause_turn`, and each pause can return another resumption token. The application should set its own limit for the turn and stop resuming when it reaches that limit, even if the latest response still offers an `available` token.

The limit matters for spending. The API bills every request that it serves, retries included, and each resuming request counts the turn's earlier output as input.